Before setting up a new tool, a legal operations manager at a logistics firm wants to know which files to pull together so he isn't hunting for them halfway through. The tool is the ai-governance-legal plugin in Anthropic's claude-for-legal repository, and its cold-start interview, the setup conversation that builds a practice profile, answers him in its opening lines.

It says it will ask to see three things: his AI or acceptable use policy, a prior impact assessment if he has one, and his key vendor AI agreements. The stated reason is: "I'll learn more from those than from anything you tell me." When a document is requested, he can paste the contents, share a file path, or say "skip for now." A skipped document is flagged as a gap in the profile so that he can fill it later.